**Listing new API credentials without exposing them**

A platform engineer maintains a spreadsheet where teammates are supposed to note each personal credential they generate for the Claude Security API, along with its end date. People forget to fill it in. The Compliance API offers a better record: `GET /v1/compliance/activities` returns a `claude_security_access_token_created` activity when a user creates a personal access token for the Claude Security API.

```
GET /v1/compliance/activities?activity_types[]=claude_security_access_token_created
```

In each result, `token_id` holds the tagged ID of the new token, in the form "sctk_...". The optional `expires_at` field gives the expiry as a date-time and may be null or absent. The token itself is never recorded, so the feed can show that one exists but cannot be used to recover a lost secret value.